At a regional theatre company, Claude should look up and amend seat holds in the box-office system without deleting them. The developer asks whether a rule can pass some verbs only.

The Claude Tag API (beta, Claude Enterprise organizations only) does this with an allow entry, a domain entry in a Bundle, that names the host and lists the wanted methods. `methods` accepts `GET`, `HEAD`, `POST`, `PUT`, `PATCH`, `DELETE` and `OPTIONS`.

```json
{
  "match": {
    "hosts": ["boxoffice.example.com"],
    "methods": ["GET", "HEAD", "PATCH"]
  },
  "action": {"type": "allow"}
}
```

This list is not an absolute barrier. A `DELETE` request still goes through if a credential matches it or if another allow entry does. The developer should therefore review the other allow entries and credentials that could match `boxoffice.example.com` before relying on this one.